The agent that a data engineer named Lucia generated last week activates at odd moments and returns loosely organized reports. She wonders how to fix it. For a generated agent that needs improvement, the AI-Assisted Agent Generation Template in the plugin-dev plugin (anthropics/claude-plugins-official) prescribes a loop: identify what is missing or wrong, manually edit the agent file, re-validate, and test again. The edits should focus on four areas. These are better-named trigger scenarios in the `description:` field and the "When to invoke" section, a more specific system prompt, clearer process steps, and a better output format definition. Lucia's odd activations point to the trigger scenarios, and her loose reports point to the output format. After editing both, she re-validates with the structure script, using her own file's path, and then tests again:

```bash
./scripts/validate-agent.sh agents/your-agent.md
```